**Setting effort from the keyboard**

Effort can be set with a key combination as of Claude Code 2.1.354, though not everywhere. Sessions through the Claude apps gateway don't have it, and neither do sessions on the Claude API when telemetry is off. Cloud users get it only with the newest models. Where it applies, Apple Terminal users press Ctrl+X followed by = or -, and the standard binding is Shift+Up/Down.